A summary that reads "Generates reports on revenue metrics" does half the work expected of it in an Agent Skill, the instruction bundle Claude reads from `SKILL.md`. It is specific about what the Skill does but silent on when to use it. Adding "Use when the user asks about revenue" supplies the missing half and repeats a key term. Anthropic's core quality checks ask for exactly this combination of what, when, specificity and key terms in the frontmatter field called `description`.